To test whether a message stopped for tool use in a Sorbet-checked file that uses the `anthropic` Ruby gem, writing `message.stop_reason == :tool_use` will not pass: Sorbet reports it as a comparison that is always false. The cause is that Sorbet lacks literal types, which led the SDK to model API enums as branded `Symbol` aliases with named constants. Beta values follow the same pattern under `Anthropic::Models::AnthropicBeta::*`, and for the stop reason the constant to use is `Anthropic::StopReason::TOOL_USE`.

```ruby
message.stop_reason == Anthropic::StopReason::TOOL_USE
```